The `budget` block in the daily-brief quickstart's `deployment.md` (anthropics/claude-quickstarts) is the spending cap of its Claude Managed Agents deployment. It has `type: limit` and a `max_list_cost` made of an `amount` and a `currency`. The amount is a string and is counted in cents, so `"500"` with `currency: USD` is $5.00 per run.

```yaml
budget:
  type: limit
  max_list_cost:
    amount: "500" # a string, in cents: "500" is $5.00 per run
    currency: USD
```